**Detecting a classifier run that gave no answer**

A classifier run in Claude Approvals doesn't always finish with one of its defined answers, and a rule's condition can test for that outcome. For a custom classifier named `repo/change_risk`, the condition `"repo/change_risk = error"` checks how such a run ended. Two words are available for the purpose, giving the forms `= error` and `= incomplete`. Neither word may be used as a value among a classifier's own outputs. Organizations on Team and Enterprise plans can use Claude Approvals during its public beta.